# Worked example: planning a bundler project for the Anthropic TypeScript SDK ecosystem tests

Suppose a contributor wants an ecosystem test project, one of the small projects that install a packed `@anthropic-ai/sdk` and test it, built around esbuild. Four questions come up.

*Will esbuild work after install?* The runner's two install steps do not execute dependency lifecycle scripts, because they use `--ignore-scripts` and its equivalents, so no `postinstall` can be relied on. esbuild ships prebuilt binaries as `optionalDependencies`, as do workerd and rolldown, and those still work.

*Which versions of the SDK's own dependencies end up in the project?* After the frozen install and before the SDK tarball is added, the runner overrides them in the temp copy's `package.json` with tarballs of the copies in the repository's `node_modules`. The project gets the versions that the root `pnpm-lock.yaml` pins.

*What test code has to be written?* The SDK calls already exist in `shared/cases.ts`, where they throw on failure and use only web-standard globals, and the `@ts-expect-error` checks exist in `shared/type-tests.ts`. The contributor registers the cases with the project's test runner or harness and adds only project-specific parts, such as module resolution, runtime-specific uploads or extra compiler flags.

*What if one step fails because of an SDK bug?* The contributor explains the bug in the optional `knownFailure` field of `project.json` and moves that step to the end so the others still run. The failure then shows as `XFAIL` without failing the run, though a failing install would still fail it. Once the step passes, the result is `XPASS`, which fails the run so that the field gets removed.